Limit testing for a non-promptable Claude offering is adversarial: the builder tries to break the restriction that the product enforces on what end customers send or see. The first round comes before launch. Another round follows any change to the model, the prompt or a feature. The builder also keeps a record of the results of these tests.